**Inference hooks and mismatched strict tool calls**

Inference hooks affect what can follow a mismatched strict tool call in the Claude API. A strict tool is one defined with `strict: true`, and a call mismatches when its input fails the JSON Schema or it names a client tool that isn't in the request. In a request that Inference hooks govern, the response can then stop with `schema_enforcement_failed` instead of running server tools or MCP tools. Discard that response without running its calls.